**`agents/`, `output-styles/`, `workflows/`, and `themes/`**

These four directories are default component locations under the root of a Claude Code plugin, used when the manifest (`plugin.json`) doesn't point elsewhere. `agents/` holds agent Markdown files, and any subfolder inside it counts as part of the agent name. `output-styles/` holds output style Markdown files, such as `terse.md`. `workflows/` holds workflow `.js` files, such as `release-audit.js`. `themes/` holds theme JSON files, such as `dracula.json`.